Two quiet stretches bother users of a trail-running route planner. One comes while Claude thinks about how to fit the climbing into a 20-kilometre loop. The other comes while the agent calls elevation, closure and water-point tools one after another.

Claude Platform has a status-line option for each moment. Thinking titles are the choice when the line should appear while Claude thinks, which covers the first stretch. Progress updates cover the second: they are short notes written between tool calls, saying what Claude found and what it does next.

For the tool-calling stretch, the planner's Messages API requests set `thinking.display` to `"updates"` and include the `thinking-display-updates-2026-08-18` beta, because that display setting is in beta. They also need a supported model, such as Claude Opus 5.6 (`claude-opus-5-6`). The developer decides between the two features by asking when the runner is waiting: during thinking or between tool calls.